An operations manager at a bakery chain likes the dashboard her team received but wants to adjust its look without hunting through hundreds of style rules. The file came from the `/build-dashboard` skill in Anthropic's Data Analyst plugin (GitHub repository anthropics/knowledge-work-plugins), which builds a self-contained HTML dashboard. That skill declares its color system as CSS custom properties, meaning named variables, on `:root`. They fall into five groups: background layers, text colors, accent colors for data, status colors and spacing. Other rules read them with `var(--name)`, so changing one declaration changes every rule that references it.

```css
:root {
    --bg-card: #ffffff;
    --radius: 8px;
}

.kpi-card {
    background: var(--bg-card);
    border-radius: var(--radius);
}
```

Editing `--bg-card` on `:root` recolors each element whose rule uses `var(--bg-card)`.